**Q: With `{ once: true }` on an abort listener, cleanup is handled, so I can skip removing it in the Anthropic TypeScript SDK?**

No. `once` only removes a listener if the signal actually aborts, so a listener stays attached when the work completes without an abort. The CLAUDE.md of `anthropic-sdk-typescript` asks for both steps: add listeners with `{ once: true }`, and also remove them when the work finishes.

The same file has a related rule for what code does on abort. Returning early is listed as a common mistake. An async function calls this instead:

```ts
signal.throwIfAborted();
```

Only an async generator returns quietly when the signal has aborted.